Telescope slews at an astronomy club's rooftop observatory sometimes throw when the mount is parked, and the developer's C# handler just writes the problem to a log. The agent that requested the slew hears nothing. A client of Claude Managed Agents (beta) that runs a custom tool always replies with a `BetaManagedAgentsUserCustomToolResultEventParams`. Success sends the output with `IsError` false, substituting "(no output)" for null or empty text. An exception becomes a failure message that the agent reads, with `IsError` true.

```csharp
string text;
bool failed = false;
try { text = RunCustomTool(call.Name, call.Input); }
catch (Exception ex) { (text, failed) = ($"{call.Name} failed: {ex.Message}", true); }

await client.Beta.Sessions.Events.Send(session.ID, new()
{
    Events = [new BetaManagedAgentsUserCustomToolResultEventParams
    {
        CustomToolUseID = call.ID,
        Content = [new BetaManagedAgentsTextBlock { Text = string.IsNullOrEmpty(text) ? "(no output)" : text }],
        IsError = failed,
    }],
});
```

`RunCustomTool` is the developer's own code, and `call` is the `BetaManagedAgentsAgentCustomToolUseEvent`.